**Safeguards on Claude models are matched to capability**

Safeguards on a Claude model are built by Anthropic to match what that model is capable of. Claude Opus 5.6, Opus 5.5, and Opus 5, for example, are more capable than Claude Opus 4.8 in many areas, and their safeguards were set in line with those gains. Claude Fable models are treated as their own topic: the Claude Help Center explains their safeguards in a separate article, "Why Claude switched models in your conversation with Fable models."